While auditing a dozen small services behind a library catalog, a new hire wants to find every place that still calls an outgoing Claude model. Her shortcut is to flag any model string containing an `@`.

On Claude Models on Google Cloud (Google managed), that search does catch all four deprecated models, since each has an Agent Platform ID ending in `@` plus a date:

- Claude Opus 4.5: `claude-opus-4-5@20251101`
- Claude Opus 4.1: `claude-opus-4-1@20250805`
- Claude Opus 4: `claude-opus-4@20250514`
- Claude Sonnet 4: `claude-sonnet-4@20250514`

It also catches one model that is not marked deprecated. Claude Haiku 4.5 uses `claude-haiku-4-5@20251001`, so matching against the four exact strings gives a cleaner audit than matching on `@`.

A service that still calls one of the four passes the full dated ID. Its retirement date is set by Google and appears on Google Cloud's Anthropic Claude models on Agent Platform page.